Priya has just joined a small software team and has been handed the part of their product that feeds material to Claude. Her manager wants a structured way for her to learn it, with something to show at the end.

The Claude Academy course "Give Claude the right context" fits that request. Its content is divided into four modules:

1. Put a file in a request
2. Answers that point to their sources
3. Count, cache, and batch
4. Keep an agent inside its context window

After the last lesson, "Use the memory tool to save details your AI agent needs later", the course has one quiz, listed at 10 minutes. The completion badge comes next, which gives Priya something to report back to her manager.